Inside a self-hosted sandbox, Claude Managed Agents (beta) executes only some of an agent's tools. The bash tool, the file tools, and custom tools served by your worker (the program you run to carry out calls) all operate within your network. Web search and web fetch do not; they run on Anthropic's side, outside the sandbox. Connections to the agent's MCP servers are likewise made by Anthropic and not by the worker.